One question about the weather in two cities can come back from the Claude API as a single response holding two tool calls. Supported models, `claude-sonnet-5-6` among them, may bundle calls like this without any setting being switched on, because it is the default. The behavior is called parallel tool use. It is not mandatory for every application, since it can be turned off when needed.